A help desk for a broadband provider routes each ticket using three tools: `escalate`, `refund` and `send_article`. The developer wants two guarantees: on new tickets, some action is always taken, and on outage reports, the action is always escalation.

In the Claude API, these map to the two forcing values of `tool_choice`, the parameter that controls when Claude uses tools. `{"type": "any"}` means Claude must use at least one tool. Naming a tool means Claude must use that one:

```json
{"type": "tool", "name": "escalate"}
```

Both count as forced tool use, and the model decides whether they are usable. Claude Fable 5.2, Claude Mythos 5.2, Claude Fable 5.1, Claude Mythos 5.1, Claude Opus 5.6, Claude Opus 5.5, Claude Sonnet 5.6 and Claude Sonnet 5.5 reject them with a 400. On those models, the developer uses `{"type": "auto"}`, states the expectation in the prompt, and retries if no call was made.